A startup founder named Kwame wants to sell a chat assistant that lets customers' security teams type their own questions to Claude about vulnerabilities. His company holds a tier in Anthropic's Cyber Verification Program (CVP), which gives verified security professionals fewer interruptions from Claude's cyber safeguards, and he is looking for the form that approves the assistant.

There isn't one yet. CVP calls this an unconstrained product: any customer-facing product that is neither a managed service nor a constrained product, such as one where customers can prompt the model. Approval for unconstrained products is not yet available. The types open for application are a managed service, where staff operate Claude and customers get only reviewed deliverables, and a constrained product (Defense Access, data retention on), where customers can't direct the model or see raw output. Serving customers without explicit approval is grounds for removal from CVP.